A language school runs five small apps, each pinned to whichever Claude model was chosen when it launched. Now every app should be able to pull current news articles for reading practice, and the developer needs to know which pins are fine.

The feature is the web search tool on the Claude API, and it supports these models:

- Fable: Claude Fable 5.2, 5.1 and 5.
- Mythos: Claude Mythos 5.2, 5.1, 5 and Mythos Preview.
- Opus: Claude Opus 5.6, 5.5, 5, 4.8, 4.7, 4.6 and `claude-opus-4-5-20251101`.
- Sonnet: Claude Sonnet 5.6, 5.5, 5 and 4.6.
- Haiku: Claude Haiku 5.5 and `claude-haiku-4-5-20251001`.

An app on any of these can add a `web_search` tool to its Messages API requests. Dynamic filtering, where Claude trims search results with code, has a narrower range: Claude 4.6 and later models and Claude Mythos Preview.